A landscape design firm's reporting page counts Claude sessions per project. The developer was puzzled that a garden-planning project showed sessions older than the project itself, and assumed that removing the project would clear them all.

The explanation is an upgrade. The project began as a classic claude.ai project and was upgraded to the new projects experience. The Compliance API, available to Claude Enterprise organizations, lists sessions from before such an upgrade under the new project, and it does so until the project is deleted.

Being listed there does not mean the sessions will be removed with it: pre-upgrade sessions can remain after a Delete project call. Since the listing under the project lasts only until the delete, the developer should save the project's session list beforehand. That list can leave out some older sessions.